**The `kv` table in the Claude apps gateway database**

`kv` is the PostgreSQL table where the Claude apps gateway keeps device grants, which belong to the device sign-in flow, along with rate-limit counters. Each row carries its own time to live (TTL), and for device grants the TTL is 10 minutes. A loop that runs every 30 seconds expires `kv` rows that are past their TTL. The spend tables are cleaned on a different schedule: an hourly sweep enforces their retention windows.